**Where the domain diagram is saved**

A picture of how a legacy system's functional domains fit together comes from the legacy-analyst subagent, which draws it in Mermaid during an assessment with the code-modernization plugin. The diagram is stored in its own file, separate from the written `ASSESSMENT.md`. The modernize-assess command has Claude save it as `analysis/$system/ARCHITECTURE.mmd`, where `$system` is the name given to the system under study.